Sessions on a Claude Code self-hosted runner (public beta, Team and Enterprise plans) can edit `~/.gitconfig` and `.git/config`, yet the `checkout` and `post-session` lifecycle hooks run git against those same files with the session's access token in their environment. From v2.1.280, the runner fixes certain git settings in a form that outranks any configuration file. They reach only the git commands that the hooks run and leave the session's git as it was. The runner delivers them as git environment variables and as `GIT_CONFIG_COUNT`/`GIT_CONFIG_KEY_n`/`GIT_CONFIG_VALUE_n` pairs.